Sign-in to the LLM gateway fails for engineers at Farah's manufacturing company with an `invalid_scope` error. She has configured Claude Desktop with `bearerTokenType: "access_token"`, and the scope being rejected, `offline_access`, is one she never typed.

Claude Desktop added it. In gateway single sign-on with `bearerTokenType: "access_token"`, the app automatically appends `offline_access` to whatever `scopes` value is supplied, unless `appendOfflineAccess` is set to `false`. Silent token refresh relies on that scope.

Farah's authorization server rejects it, so she makes two changes. She sets `appendOfflineAccess` to `false`, and she includes her provider's own refresh-token scope in `scopes`.

Administrators on Microsoft Entra ID, Okta or Auth0 should keep the automatic append. The append doesn't happen with the default `bearerTokenType: "id_token"` and an explicit `scopes` value.